Common Issues, stored at `troubleshooting/common-issues.md`, is a troubleshooting guide inside the `zoom-meeting-sdk-windows` skill of the partner-built Zoom plugin for Claude. It holds error code tables for the Zoom Windows Meeting SDK in six categories: SDKERR, AUTHRET, Login, BO, Phone and OBF. The skill's documentation index lists it as the answer to the question "What error code means what?" and, like the skill's other documents, it is based on SDK v6.7.2.26830.